Sisense MCP, the connector that lets Claude answer questions from Sisense analytics, has prerequisites that a user must meet before connecting. The user needs a Sisense account, and that account must be on an instance where Sisense Intelligence (Cloud-Linked Features) is enabled. The user also needs access to whatever data they want to ask about.